**Limits on a request hook's answer**

A request hook, the `request` executable of Claude Code's self-hosted Agent Proxy, decides by exit code whether a request passes (0), is blocked (2), or is answered by the hook (3). Its answer can't modify the request. In particular, it can't add credentials to the request, change the request's headers, or change where the proxy sends the request.